A software architect finds that the document describing her service's attack risks was written at design time and no longer matches the code. Anthropic's Michael Moore says in "Seven security projects for defenders to start now" (December 18, 2026) that many teams threat model once and let the document go stale. He recommends keeping a threat model in each repository and updating it in the same pull request as any change that affects it. An agent can compare each change against the model, flag a new entry point, data flow, dependency, or trust boundary that it doesn't cover, and draft the update for the author to approve. A current model also gives the reviewing agent the context to tell which findings matter. For repositories with no threat model, the Claude Security plugin (beta) can read the code and draft a version for the team to review.